A study coordinator opens the newest file in her project folder and is puzzled that it begins partway through the protocol, with none of the earlier material. This matches how Step 4 of the clinical trial protocol skill, in Anthropic's life-sciences GitHub repository, is written.

Step 4 tells Claude to generate Section 8, then Section 9 using the sample size calculation results, then Section 10 and Section 11. Claude is to write only those four sections to a new file, `waypoints/04_protocol_operations.md`, and confirm that the file was created successfully.

The earlier material sits elsewhere: Sections 1-5 in `waypoints/02_protocol_foundation.md` and Sections 6-7 in `waypoints/03_protocol_intervention.md`. The final concatenation of all protocol sections is left to Step 5 of the skill, so the coordinator should proceed to that step for the joined document.